**Agents are clearly the exciting part of building with Claude. Shouldn't a new project default to one?**

The general recommendation is the opposite: implement workflows wherever possible, and resort to agents only when they are truly required. A workflow is a predefined series of calls to Claude for a known problem, while an agent gives Claude basic tools and lets it plan its own steps.

Agents are technically interesting, but your primary goal as an engineer is to solve problems reliably. Users probably don't care that a fancy agent sits behind the product. They want something that works 100% of the time. Workflows execute more predictably and have a higher successful task completion rate than agents, which makes them the better default.